When a Model Context Protocol (MCP) server needs input from the user in the middle of a call, it can halt at that point, present a form or send a link, and afterward continue from the place where it stopped. Anthropic's Claude changelog describes this pause-and-resume behavior for Claude and Claude Code, with servers that support it, under the name MCP elicitation.